**Q: One of my guys forgot to clock out. If I tell Claude the time, will the payroll-prep skill put it into Gusto? And am I right that it will only use a time I actually give it?**

You are right on both points. In the payroll-prep skill from Anthropic's Small Business plugin, a missing punch that the owner fills in is written to Gusto with the `record_time` tool. Two conditions apply. The times written must be ones the owner has stated, and they are shown to the owner first, before anything is recorded. So you supply the clock-out time, you see the entry, and then it goes into Gusto.